**Q: Honestly, my proposal template is a bit dated. I'm assuming Claude will modernize the layout when I use the proposal-builder skill in Anthropic's Small Business plugin?**

No, it is instructed to do the opposite. The skill's gotchas file tells Claude to match your template exactly, including the parts that could be improved, and it counts a cleaner, more modern layout than your own as a mistake. The reason given is that a proposal which doesn't look like the owner's other proposals gets rebuilt by hand, and that rebuilding is the exact work the skill exists to remove. The file sums this up as "Familiar beats better." Improvements aren't ruled out: Claude should offer them separately, after the proposal is out the door.